**Pre-flight checklist: sending an outcome to a Claude Managed Agents session (beta, Python SDK)**

Run through these checks before shipping code that defines an outcome, meaning a task plus a rubric that the session's work is graded against.

- **The outcome is an event.** `sessions.create()` has no outcome field. Create a normal session and send `user.define_outcome` to it.
- **One round trip is possible.** The same event, with the same rules, can go in the session's `initial_events` array:

```python
session = client.beta.sessions.create(
    agent=AGENT_ID,
    environment_id=ENVIRONMENT_ID,
    initial_events=[
        {
            "type": "user.define_outcome",
            "description": "Produce a CSV of product prices",
            "rubric": {"type": "text", "content": RUBRIC_MD},
        }
    ],
)
```

- **The array holds a single outcome, and it has a rubric.** A second `user.define_outcome` in `initial_events`, or one lacking `rubric`, makes the whole create fail with a 400.
- **No kickoff message follows.** The agent begins work when it receives the outcome, so do not also send `user.message`. One exception applies: an outcome worded generally, such as "fixes the reported bug", needs the bug report itself. In that case a single `initial_events` array carries the `user.message` first and the outcome second.
- **No extra header is set.** The SDK attaches `managed-agents-2026-04-01` to all `client.beta.sessions.*` calls automatically, and outcomes require nothing beyond it.
- **The stream handler expects an echo.** The `user.define_outcome` event returns on the session's event stream with an `outcome_id` and a `processed_at`, both assigned by the server rather than by your code.